**I heard the evidence for Rori's learning gains comes only from Rising Academies' own usage data. Is that right?**

No. Anthropic's case study on Rising Academies attributes the result to school-based studies by researchers from the University of Oxford and JPAL. Those studies showed Rori, the Claude-supported math tutor that Rising Academies offers to students in Sub-Saharan Africa, producing a 0.3 standard deviation effect size in math learning. An effect size of this kind expresses a gain in units of the spread of scores. The case study calls the result equivalent to accelerating a year's worth of learning, and also describes it as accelerating progress beyond a typical school year.